A property-management firm runs its tenant chatbot on Amazon Bedrock through `bedrock-runtime`. A developer there wants old messages summarized without making tenants wait, and she needs to know whether her platform offers this and how to turn it on.

The feature she wants is background compaction: a summary is requested while the conversation continues, then swapped into the history when it arrives. It is in beta, under the beta header `compact-2026-09-04`. On `bedrock-runtime` it is reached through the InvokeModel API, and there the beta is sent in the request body.

If the firm moves later, background compaction is also in beta on the Claude API, Amazon Bedrock, Claude Platform on AWS, Claude Models on Google Cloud (Google managed) and Microsoft Foundry. Supported models are not identical on every platform, so she should confirm her model on the platform she picks.